**Q: My icon file is a valid inline PNG, but does the kind of connector matter? Mine is a custom one named "Claude Task Board."**

Both the connector type and the name matter. Claude displays a declared icon for an MCP App, its in-conversation interface, only when the connector falls into one of two groups: it has a Verified listing, or it's a custom connector with an address that doesn't match any directory listing.

Your name fails the second check. The tool's title, and the name of a custom connector, must not include Claude's name or Anthropic's name. Rename it to something like "Task Board" and check the tool title too. Even then, some organizations and conversations don't offer declared icons.